**Why the Managed Agents MCP server left claude-cookbooks**

The Managed Agents MCP server, an example built for Claude Managed Agents (Anthropic's hosted runtime for stateful, tool-using agents), is a runnable app rather than a notebook. That is the reason it was moved out of anthropics/claude-cookbooks. According to the cookbooks repository, runnable apps belong in anthropics/claude-quickstarts, while claude-cookbooks keeps the notebook demos, so the server went to claude-quickstarts.